The design-system skill of Anthropic's Design plugin lists six categories of design tokens, the atomic values that define a visual language. Colors cover brand, semantic and neutral values. Typography covers scale, weights and line heights, while spacing covers scale and component padding. Borders include radius and width, shadows are given as elevation levels, and motion consists of durations and easings.